**Backslashes and "path escapes plugin directory" on macOS and Linux**

On macOS and Linux, Claude Code raises "path escapes plugin directory" for any plugin component path containing a backslash, wherever it appears and even when the path stays inside the plugin:

```text
commands path escapes plugin directory: ./commands\deploy.md — its path contains a backslash, which is not resolved reliably on this platform
```

A plugin using Windows-style separators therefore loads on Windows and hits this rejection on the other two platforms. Rewrite the declared path with forward slashes, such as `./commands/deploy.md`.